A support agent at a payroll software company has just closed a long ticket, and the fix is buried in a thread that no customer will ever read. She wants to turn it into something customers can look up themselves.

The `/kb-article` skill in Anthropic's customer-support plugin, published in the GitHub repository anthropics/knowledge-work-plugins, does this. It has Claude draft a publish-ready knowledge base article from a resolved support issue, a common question, or a documented workaround, and it structures the content for searchability and self-service. The plugin is designed primarily for Cowork, Anthropic's agentic desktop application, and also works in Claude Code. She installs it with:

```
claude plugin marketplace add anthropics/knowledge-work-plugins
claude plugin install customer-support@knowledge-work-plugins
```

She then types `/kb-article` followed by the ticket reference or a description of the resolved issue.